# Questions and answers: how the siege skill protects partial work

`/math-proof:siege` is a skill in the math-proof plugin for Claude Code that runs rounds of sub-agents on one mathematics problem, with a judge maintaining a summary and a ledger of claims.

**When do the protective rules begin?** The judge's plan brief contains placeholders that depend on the round number. `{ESC_SUMMARY}` is empty before round ESC_ROUND and supplies the rules below from then on. Two other placeholders shift elsewhere: `{CONCLUDE_RULE}` changes at MIN_ROUNDS, and `{HORIZON}` stays empty until the last two rounds.

**What is kept if the goal is never reached?** The summary's "Standing results" section, around which the final document is then built. It lists PROVED lines with their locators: general theorems covering all parameters, exact reformulations or reductions of the goal to a named simpler or classical statement, and complete solutions of natural special cases. Nothing is dropped from it, and an entry off the present track is labelled 'not on the current line'.

**Does one discouraging answer end a route?** No. Under the "Dead ends" rule, a route dies only when a precise statement was REFUTED, recorded with the result file that refuted it. An obstruction reported in one file, a failed search within one ansatz or one candidate, or a route reaching part of the goal closes just that candidate. Such routes appear under open gaps as 'set aside, not refuted'.

**How is a sound line shielded from a false refutation?** The missing statement, the one unproved claim the proof chain needs, must be self-contained, with all quantifiers, definitions and usable hypotheses included. Stripped of a needed hypothesis it would be false. It may restrict its scope only if PROVED entries cover everything excluded; otherwise it is a special case.